**The "Rename" option in the Claude app**

"Rename" changes the name of an individual conversation in the Claude app. It is found among the options attached to the conversation's name. To use it, go to the conversation in question, click the name displayed at the top of the screen, and pick "Rename" when the options show up. The same set of options also contains "Delete", which removes the conversation.